**Compaction rejected although the async tool already finished**

A summary request can fail with a 400 error in a conversation that used async tools, even when every tool has completed its work. Completion doesn't lift the restriction, because the Claude Messages API rejects the request based on what the history contains. On-demand compaction, requested through the `compaction` parameter under the `compact-2026-09-04` beta header, keeps returning the error while `messages` still includes a `tool_result` block marked `status: "running"`.